# Worked example: teaching the briefing agent a preference

This example follows Stage 3 of the Agent SDK workshop's guided demo, a company-briefing agent written with the Claude Agent SDK for Python and running on `claude-sonnet-4-6`.

**Setup.** All three switches in `config.py` are on:

```python
ENABLE_TOOLS = True
ENABLE_SUBAGENTS = True
ENABLE_MEMORY = True
```

The memory switch gives the agent two ordinary tools, built with the standard `@tool` decorator pattern:

```python
mcp_servers["memory"] = make_memory_server()
allowed_tools.extend(["mcp__memory__save_memory", "mcp__memory__list_memories"])
```

**First run.** You start `./workshop demo` and say, "I prefer bullet points over paragraphs." After the briefing, look for the agent calling `save_memory(category, note)`:

```
→ calling mcp__memory__save_memory(category='preferences', note='User prefers bullet points over prose paragraphs')
```

The note lands in `memory_store.json`, which you can open to inspect the raw store.

**Second run.** You exit and run the demo again. Restarting the terminal in between makes no difference, since the memories persist. Before the agent starts, the console prints:

```
Loaded memories from previous sessions:
  • [preferences] User prefers bullet points over prose paragraphs  (2026-03-05 14:32)
```

When you send your request, a hook (a Python callback that the SDK fires automatically) reads the store and returns this value:

```python
return {
    "hookSpecificOutput": {
        "hookEventName": "UserPromptSubmit",
        "additionalContext": "MEMORIES FROM PREVIOUS SESSIONS:\n- [preferences] User prefers bullet points...",
    }
}
```

The SDK weaves the `additionalContext` string into the system context ahead of sending your message. From the model's side, the preference looks like something you said in this session, so the briefing should use bullet points although you never repeated the request.

**Starting over.** Run `./workshop reset`, or delete `memory_store.json`, to clear what was saved.